**`allowedMcpServers` from parent settings**

`allowedMcpServers` supplied through parent settings, which come from the app launching Claude Code, is honored when no admin list is in force. `allowManagedMcpServersOnly` doesn't stop it, since that lock enforces whichever list wins as the managed value. Setting the list in the highest-priority admin source, beside the lock, blocks the parent's list. Before Claude Code v2.1.223, a value for either key in any admin source was enough to block it.

```json
{
  "allowManagedMcpServersOnly": true,
  "allowedMcpServers": [{ "serverUrl": "https://mcp.internal.example.com/*" }]
}
```